**mgdb: a protein database for Claude**

mgdb, whose name stands for metagenomic database, is a plugin listed in the Claude marketplace under the line "Explore proteins and genomes from public archives." It connects Claude to a database of proteins drawn from genomes and metagenomes held in public sequence archives. The access is read-only, so Claude can retrieve records from the database but cannot change them.

Work with mgdb usually begins with one protein. A user can find it in two ways: by looking it up by its sequence, or by matching it to close known relatives. Once the protein is located, mgdb can show five kinds of context:

1. the family it belongs to
2. its Pfam domains
3. the genes that neighbor it
4. the DNA nearby
5. the samples it came from

Close matches are not the limit of the search. mgdb also lets a user look for distant relatives of a protein, and it offers two routes for that: a search by sequence and a search by structure.

One boundary shapes every answer the plugin gives. The data behind mgdb is a fixed snapshot, and genomes released after early February 2026 are not part of it. A protein known only from a genome released after that point is therefore outside what mgdb covers, whichever kind of lookup or search is used.